The `hooks` key in a skill's frontmatter should no longer contain an approving hook once that hook has been moved to the plugin's `hooks` directory. After the skill has started, a copy that stays in the header runs in place of the plugin's copy, and its approval doesn't count. The rule behind this applies to **Auto mode** in Claude Desktop 19.9903.1 or later, where header hooks can deny or ask but don't approve tool calls.